# How to list skills with the Anthropic Terraform provider

The Anthropic Terraform provider, published at `anthropics/anthropic`, is in public beta, and breaking changes may require updates to a configuration as development continues. Among its data sources is `anthropic_skills`, which fetches a list of skills and hands them back in a read-only attribute named `items`. The type of `items` is an Attributes List, meaning a list whose entries each carry their own named attributes.

**Step 1: Declare the data source.** No argument is required. The block accepts two optional arguments, `max_items` and `source`.

**Step 2: Decide how many skills to fetch.** `max_items` is a Number that caps the count. Leaving it out, or setting it to 0, makes the data source fetch every item.

**Step 3: Decide whose skills to fetch.** `source` is a String filter. Set it to `"custom"` to receive only user-created skills, or to `"anthropic"` to receive only Anthropic-created skills.

The following configuration asks for at most 25 user-created skills:

```hcl
data "anthropic_skills" "mine" {
  max_items = 25
  source    = "custom"
}

output "my_skills" {
  value = data.anthropic_skills.mine.items
}
```

**Step 4: Read the result.** Because `items` is read-only, a configuration references it, as the output above does, and never assigns to it. Changing `max_items = 25` to `max_items = 0` keeps the `"custom"` filter but removes the cap, so all user-created skills are fetched.